**How do I look up one specific spend limit increase request in the Claude API?**

*Q: I have the ID of a request someone made to get their spend limit raised. Is there a way to fetch just that one record from the Claude API?*

Yes. The Claude API has a Get Spend Limit Increase Request endpoint for exactly this job. It uses the HTTP GET method and sits under the organizations path:

```
GET /v1/organizations/spend_limit_increase_requests/{spend_limit_increase_request_id}
```

Substitute the ID you have for the placeholder at the end of the path. The call retrieves that single spend limit increase request and returns it as a `SpendLimitIncreaseRequest` object. The full URL starts with `https://api.anthropic.com`, followed by the path shown above.